**Q: What are the exploration agents in Anthropic's feature-dev plugin told to look for?**

They are the `code-explorer` agents, launched in Phase 2 (Codebase Exploration) of the Feature Development Plugin's `/feature-dev` workflow. The plugin's README shows three tasks that they receive, with bracketed placeholders:

- "Find features similar to [feature] and trace implementation"
- "Map the architecture and abstractions for [area]"
- "Analyze current implementation of [related feature]"

One task follows comparable features through the code, another charts how an area is structured, and the third studies how a related feature works at present. The phase runs 2-3 of these agents in parallel, each on a different aspect.